Some workflows are open-ended and complex, and the path to the data they need isn't defined ahead of time. The Claude marketplace carries a plugin whose listing says it was designed for that situation and which offers flexible data access. The plugin's name is S&P Global - Adaptive Retrieval.